**Blocking internet access from day one versus later**

On a first Kubernetes install of self-hosted Claude Managed Agents, blocked internet access arrives with the ordinary sandbox install, once `cma-values.yaml` sets `egress.mode: closed`:

```bash
helm install cma kubernetes/chart --namespace cma -f cma-values.yaml --wait
```

AKS (Azure Kubernetes Service) clusters must satisfy extra `closed` requirements first. Making the move later erases the `/workspace` files of every session for good, even sessions that have ended. In that case, wait for active sessions, save what you need, and remove earlier sessions' sandboxes. Only then run the same command with `upgrade` in place of `install`.